Most nights, the report job that Amara maintains for a logistics firm finishes in minutes. Some nights it sits until morning with no output and no error. Her script leaves its event loop only when the agent finishes its answer normally.

A Claude Managed Agents session (beta header `managed-agents-2026-04-01`) can go idle for other reasons. It may be waiting on a tool confirmation, or it may be out of retries, and in those cases the stop reason isn't `end_turn`. A loop that waits only for `end_turn` hangs. The fix is to exit on any `session.status_idle` event and inspect `ev.stop_reason.type` so that an unusual stop gets reported. The loop should also break on `session.status_terminated`, which covers unrecoverable errors. With the Python SDK:

```python
with client.beta.sessions.events.stream(
    session.id, betas=["managed-agents-2026-04-01"]
) as stream:
    for ev in stream:
        if ev.type == "session.status_terminated":
            break
        elif ev.type == "session.status_idle":
            if ev.stop_reason.type != "end_turn":
                print(f"idle without end_turn: {ev.stop_reason.type}")
            break
```